Pull requests opened by `claude[bot]` can pass the Claude Approvals check with the title **Passed; no approval from Claude** until the repository gains a second app. Installation on the repository falls to a GitHub organization owner, at github.com/apps/claude-approvals/installations/new. Linking to your Claude organization happens at claude.ai/settings/claude-approvals/github/finish, and it takes an Owner or Claude Ship admin who owns the GitHub organization as well. Anthropic support is the contact when linking doesn't work. The app in question is the Claude Approvals GitHub App.